In one early test run of the Claude Code Migration Kit, the step that installs the deny settings was silently skipped, and nothing noticed. Prompts 03 and 04 check for `.claude/settings.json` in the target repo and halt if it is missing. The human creates it from the kit's `templates/settings.json` ahead of any translation fan-out, meaning before prompt 03, since Step 2's pilot must run with the denies in force. The settings remain on through prompt 05 (Step 4, compile), and Step 6's fix loops get the test denies switched back on.